**Trimming subagent descriptions in Claude Code**

Deleting unused agent files and writing shorter `description` frontmatter both reduce the tokens that Claude Code counts for your subagents. The editing doesn't have to be manual: Claude can trim the descriptions in a folder like `.claude/agents/` if you ask. The count covers each non-built-in agent's name and description, and its estimated threshold is 15,000 tokens. These steps are the remedy for the warning `Agent descriptions are over the 15.0k-token limit`, which also appears in the short form `agent descriptions are too long`.